A backend engineer at an online bookstore has an API in one repository and the client library that calls it in another. Renaming a field means editing both, and she wishes an assistant could handle the two changes in one go.

Anthropic's roadmap for the Claude Code GitHub Action, an action that answers questions and implements code changes in GitHub PRs and issues, planned for this. Under "Path to 1.0", ROADMAP.md in anthropics/claude-code-action listed "Cross-repo support", described as enabling Claude to work across multiple repositories in a single session. Her two-repository rename is the kind of work that item was aimed at. It was a planned feature in a roadmap written during the beta on the way to `v1.0`, and the roadmap stated that it was subject to change based on user feedback and development priorities.